Researchers entering a new domain often need a thorough literature review or a high-level synthesis rather than a single answer. One of FutureHouse's Claude-powered agents is designed for that deeper analysis: it can draw on several specialized scientific databases, OpenTargets among them, and delivers complete, structured reports that include abstracts and conclusions. The agent is called Falcon.